**Q: I rely on a Claude Code plugin hook to block certain actions. My understanding is that if the hook can't give an answer, the action gets refused instead of slipping through. Is that so?**

That's so, since Claude Code 2.1.299. For actions that a plugin hook can block, the release changed the outcome to refusal in two failure cases: when the hook cannot be handed the action, and when the hook cannot hand back its answer. Such actions are no longer let through. If the tool in question has already run, Claude Code withholds its result.